An aquarium-care advisor sometimes answers cheaply after its prompt changes and sometimes reprocesses nearly everything, and its developer cannot see a pattern. Each Messages API request to `claude-opus-5-6` holds function definitions, fixed instructions, retrieved species sheets and the chat, in that order.

Prompt caching explains the pattern. Each `cache_control` marker, called a breakpoint, closes one cached segment. A change invalidates its own segment and every segment after it, and the segments before it remain valid. With the order tools, instructions, RAG (retrieved) documents, conversation:

- New species sheets leave two segments reusable: tools and instructions.
- A changed conversation leaves three reusable: tools, instructions and documents.

The position of a change therefore decides how much is reused. On Claude models with preserved thinking, editing earlier content can also produce a 400 error when thinking blocks are sent back, so mid-conversation changes go in a new message.